**An empty variable still wins over the file**

The deployment template at a music streaming startup defines `CMA_MCP__ALLOWED_HOSTNAMES` with a blank value, left over as a placeholder. An operator who is enabling workload authorization grants (beta) for a playlist-curation agent assumes that a blank variable is ignored, and edits only `mcp.allowed_hostnames` in the settings file.

On a self-hosted Claude Managed Agents server, that assumption is wrong. When the environment variable `CMA_MCP__ALLOWED_HOSTNAMES` is set, even to an empty value, it overrides the list in the settings file. The hosts needed for grants, meaning the MCP server, the authorization server and its token endpoint, won't be allowed by the file edit alone. Change the variable too. After the restart, each server logs the `mcp.allowed_hostnames` list, which lets the operator check it against the intended entries.